Nonprofits use a grant-writing workspace where staff type any request to Claude and read whatever it produces. The workspace's maker hopes to move every nonprofit onto Enterprise Frontier Safeguards (EFS) in one step, then learns that several of them don't qualify.

The workspace is a promptable offering: instructions and output are both open-ended. Its end customers, the nonprofits, have something close to general API access to Claude and decide for themselves what it's used for. For that reason, each one has to be eligible for EFS at the time it is first served with EFS. Eligibility for zero data retention (ZDR), available on certain models, follows the same rule.

The nonprofits that don't qualify needn't be dropped. They can still be served with standard data retention and human review, as described in [Covered models](https://support.claude.com/en/articles/15425695-covered-models). The maker checks each nonprofit individually and splits the rollout accordingly.